A school office coordinator, Marcus, connects an outside company's scheduling add-on to Claude. He assumes that because he reached it through Claude, Anthropic hosts it and decides what happens to the information sent to it.

For any third-party connector in Claude, meaning one built by someone other than Anthropic, that is not the case. Anthropic doesn't run the connector's servers and doesn't control how the connector handles the user's data. The developer decides which tools the connector exposes and can change them at any time. This holds whatever the label says: Verified with its checkmark, Community, or a Custom connector added by URL. How the scheduling connector treats Marcus's data is in the hands of the company that operates it, so he should connect only if he trusts that company.